Franz-Josef Schrepf, Head of Enterprise Revenue and Partnerships at OpusClip, described what his team's Claude Code workflows give him each week: "Claude will feed back the top 10 decisions I need to make this week. Suddenly the dots between sales, product, marketing, and CS connected themselves." CS refers to customer success. His team at the AI video clipping company uses Claude Code to turn call transcripts and other data into a weekly revenue report, and it had moved from Claude Opus 4.5 to 4.6.